**Q: A colleague says that once we add Anthropic's child-safety system prompt to our kids' reading app, we're covered. True?**

No, the prompt is not meant to stand alone. If Anthropic provides a child-safety system prompt, organizations that serve minors through products built on Anthropic's API(s) should implement it, but as one part of a comprehensive suite of safety measures. Anthropic notes that technical measures of this kind are helpful yet not infallible. Your reading app should pair the prompt with your own safety features tailored to how children use it, for example content moderation and filtering or monitoring and reporting mechanisms.